A technical writer named Tomasz is rewording the instructions that his Claude Code sessions start with. He wants each request to reflect his latest wording, not the version that was recorded for the conversation.

The flag he needs arrived in Claude Code 2.1.267:

```bash
claude --system-prompt-snapshot off
```

With it, Claude Code renders the system prompt fresh on every request instead of reusing the conversation's recorded prompt. It is meant for iterating on prompt text.

The same release also extended recording, to improve prompt-cache stability. From 2.1.267, subagents and sessions started with `--system-prompt` or `--append-system-prompt` record the system prompt and tool definitions once instead of re-rendering them. Tomasz passes `--system-prompt-snapshot off` while he is drafting and leaves it out when he wants the recorded prompt reused.